**Browser use classifiers can be turned off through support**

Anthropic's prompt injection classifiers for the browser use tool (`browser_toolset_20260801`) automatically scan browser output for instructions planted in webpages. The protection isn't ideal for every use case, and one example is a use case with no human in the loop. To opt out and have the classifiers turned off, contact support at https://support.claude.com/en/. Precautions such as isolating the browser and restricting the hosts it can reach are important whether or not the classifiers run.